A front-end developer, Aiko, asks Claude to install packages on her Mac, and the install fails. Out of habit she opens `~/.npm/_logs` to read npm's log, but nothing new is there.

She runs Claude Code with its sandbox, which confines the commands that Claude runs. Claude Code 2.1.359, released January 5, 2027, changed sandboxed commands on macOS and Linux so that npm's logs are written to the sandbox's temp folder. In the same change, `~/.npm/_logs` stopped being writable by default for those commands.

So the log for a failed sandboxed install is in the sandbox's temp folder, and that is where Aiko looks. She also updates a little helper script that used to print the newest file from `~/.npm/_logs`, since sandboxed npm runs on 2.1.359 no longer leave their logs in that home-folder location by default.